**Q: I'm new to administering Claude Enterprise. How do we request MCP tunnels, and how will we know the request went through?**

Ask your Anthropic account team, which is the only route to access. Put your organization ID in the request. You'll find it in claude.ai under **Organization settings > Organization and access**.

Once the organization has access, an Owner sees **Tunnels** in **Organization settings**. Owner here means a member with either the Owner or the Primary Owner role. That page is where an Owner creates the tunnels that connect private Model Context Protocol (MCP) servers to claude.ai. If your organization took part in the claude.ai research preview, the page is already there, so seeing it doesn't confirm access. Those organizations still have to ask before upgrading.